**Past versus current versus might-happen findings in clinical-note-extract: which field, which values?**

The field is `temporality`, one of the three assertion axes in the clinical-note-extract skill from Anthropic's anthropics/healthcare repository. Its values are `current`, `historical` and `hypothetical`, and `current` is the default. Past or resolved findings become `historical`, signalled by wording such as "history of", "prior" or "s/p". A finding becomes `hypothetical` when it is conditional, anticipated, monitored for, the target of prophylaxis, or something to rule out. "History of DVT in 2018." is therefore `historical`, while "for DVT prophylaxis" and "Rule out PE." are `hypothetical`.